To work out which teams a sales manager runs in Common Room, Claude needs the caller's own id and then the Persona objects (teams) whose `managedBy` field equals it. The id comes from `commonroom_list_objects` with objectType `Me`, which also returns `personas`. The Persona lookup applies a `stringFilter` clause with op `eq`:

```json
{"type":"stringFilter","field":"managedBy","params":{"op":"eq","value":"<Me.id>"}}
```

That clause sits in the `clauses` array of an `and` filter. Matching ids go into `filters.personaIds`, which covers sub-teams too. This lookup, done once per conversation, opens the manager-report skill of the Common Room plugin.